**Finance wants a chart of Claude cost per employee, broken down over time. I was going to pull it from the Spend Limits API since it has "spend" in the name. Right tool?**

Not for that chart. Per-user and time-bucketed reporting on usage and cost belongs to the Analytics APIs or the Usage and Cost Analytics API, so build the finance view on one of those. The Spend Limits API, which is available only to Claude Enterprise organizations, is about control: setting and reading members' spend limits and handling their requests for an increase. It does report each member's period-to-date spend next to their limit, which helps when deciding on a cap, but that figure is not a breakdown over time.